The claude-code devcontainer feature, published in Anthropic's GitHub repository anthropics/devcontainer-features, installs the Claude Code CLI (command-line interface) globally inside a dev container. It is switched on by listing it under `features` in the container's devcontainer.json file, using the identifier `ghcr.io/anthropics/devcontainer-features/claude-code:1`. The feature has one stated requirement: both Node.js and npm must be available in the container.